**`cfg.enable_autocompaction` in computer-use-best-practices**

`cfg.enable_autocompaction` turns on the API's server-side context-management edit in the computer-use-best-practices quickstart from Anthropic's claude-quickstarts repository. The two fields involved are:

```python
cfg.enable_autocompaction
cfg.autocompaction_trigger_tokens
```

Once total input tokens cross `cfg.autocompaction_trigger_tokens`, the server runs a separate sub-call that condenses the conversation so far into a short summary block. On the next turn the client drops everything before that block. Autocompaction is a first-party-only beta feature, and enabling it with `provider != "anthropic"` raises a `ValueError` at startup.